**`web_search_tool_result` block (Claude Messages API)**

`web_search_tool_result` is the content block that carries the outcome of a web search in a Claude Messages API response. It has a `caller`, a `tool_use_id` string and a `content` field with two possible forms. The first is an array of items of type `web_search_result`, each with `url`, `title`, `encrypted_content` and `page_age`, where `page_age` is a string or null. The second is a single object of type `web_search_tool_result_error`, which holds an `error_code`.